A developer who favors Python, or who wants to wrap a Python library as an MCP server, gets pointed by Anthropic's `build-mcp-server` skill to a framework built on decorators that needs very little boilerplate. Two packages share a similar name, so the skill is specific. The FastMCP 1.0 that comes inside the official `mcp` SDK is frozen and is not the one meant. The recommended one is jlowin's FastMCP 3.x, which is on PyPI under the name `fastmcp`.